A developer adding a sample dialogue to Anthropic's Python insurance chatbot for the Claude API types it as ordinary text and creates no extra API message for it. The customer's line begins with `H:`, the assistant's line begins with `A:`, and a numbered opening and closing tag surround the pair. All five dialogues, tagged `<example 1>` to `<example 5>`, live between the triple quotes of a single constant named `EXAMPLES`, shown here cut down to its second dialogue:

```python
EXAMPLES = """
Here are a few examples of how you can interact with customers:

<example 2>
H: Hi, what are your business hours?

A: Our business hours are Monday to Friday, 9 AM to 5 PM EST.
If you have any questions or need assistance, feel free to reach out during those times.
How else can I assist you today?
</example 2>
"""
```